For local recording of a Zoom meeting, the endpoint that returns the join token has two listed granular OAuth scopes and no `:master` form:

```
meeting:read:local_recording_token
meeting:read:local_recording_token:admin
```

The Zoom plugin for Claude shows a wider set for two other in-meeting features in its scopes reference. Getting a meeting's token maps to `meeting:read:token`, using in-meeting controls maps to `meeting:update:in_meeting_controls`, and both of those names also appear with `:admin` and with `:master`.